Synthesize-research, a skill in Anthropic's product-management plugin, advises using each kind of research data to strengthen the other. Quantitative data should prioritize qualitative findings, because a theme from interviews is more important if usage data shows that it affects many users. Qualitative data should in turn explain quantitative anomalies. The skill's illustrative example is a drop in retention: on its own it is only a number, and interviews reveal that a confusing onboarding change caused it.